**`API_TIMEOUT_MS` in Claude Code**

`API_TIMEOUT_MS` limits how long Claude Code waits for response headers. It places no limit on how long the response streams once the headers arrive. On connections where the first-byte deadline (Claude Code's timer for missing response headers) doesn't run, a positive value under `300000` makes an unanswered request retry in less than 5 minutes. Keep the value above the longest header wait and the longest non-streaming request you expect, because a request that needs more time will time out again on each retry.

```bash
# 4 minutes
export API_TIMEOUT_MS=240000
```